A project manager for a multi-hospital study has two blanks in her staffing chart. Nobody is yet named to decide how patients get assigned to treatment arms, and nobody is named to settle whose name goes on the paper.

The Section 10.5 guidance of Anthropic's clinical-trial-protocol skill (anthropics/life-sciences repository) fills both. The biostatistician generates the randomization schedule. That person also writes the statistical analysis plan (SAP), reviews and validates the sample size, performs the analyses, runs interim analyses if they are planned, prepares the statistical sections and supports regulatory submissions.

Publication and authorship decisions go to a steering committee, if applicable, which also handles protocol design, amendments and study oversight. Its members are the Principal Investigator (PI), the sponsor, key opinion leaders (KOLs) and the biostatistician.